Months ago, an IT administrator gave an automation identity elevated standing in her Anthropic organization for a migration. The migration is done, and she plans to delete that line from the Terraform file so the identity drops back to the ordinary level.

Deleting the line would not do that. On the `anthropic_service_account` resource of the Anthropic Terraform provider (public beta), the optional String argument `organization_role` sets the org-level role of the service account, a named non-human identity. It accepts "admin" or "developer" and defaults to `developer`, but removing it from the configuration keeps the current value. A service account set to "admin" therefore stays at "admin" when the line disappears. To lower the role, she states it explicitly and applies:

```terraform
resource "anthropic_service_account" "example_service_account" {
  name              = "migration-bot"
  organization_role = "developer"
}
```